**Q: Last line reads `Session idle:` plus something that isn't `end_turn`. Bug? (Claude Managed Agents beta, async tools tutorial client, Python SDK.)**

The client is doing what its code says. It never compares the stop reason with `end_turn`; it only excludes `requires_action`, the state in which a tool call waits on you:

```python
case "session.status_idle":
    # At requires_action, a call waits on you, so keep reading
    if event.stop_reason.type != "requires_action":
        print(f"Session idle: {event.stop_reason.type}")
        break
```

Every other stop reason on a `session.status_idle` event passes that condition, so the client prints it and exits. Read the value after the colon instead of assuming that an exit means `end_turn`, and look up how a thread goes idle after a stop to interpret it.